**If our bootstrap server goes down in the middle of the afternoon, do people who already have Claude Desktop open lose their configuration as soon as the cache expires?**

They don't. When a re-fetch from the bootstrap server (the HTTPS endpoint that supplies each user's configuration) fails, Claude Desktop keeps the last good response from the current session and retries. The app enters the degraded state only when there has never been a usable response in that session.

That protection is limited to the running session. The response is held in memory and isn't saved for the next launch, so someone who starts the app during the outage stays in the degraded sign-in state until the server recovers, unless the device can use its own inference connection.